A Compliance Access Key or Admin API key that lost or changed characters during storage no longer matches a usable key in the Claude Compliance API. Diagnosis starts by checking what the client actually transmits against the secret recorded at key creation. If the recorded secret is itself wrong, it cannot be viewed again, since the full value appears a single time, and a new key must be created. The API reports this mismatch as a 401 `authentication_error` with the message `API key is invalid.`